**Which passage of my search result did Claude cite?**

*Claude Messages API, `search_result` block with several text blocks, citations enabled. How do I tell which blocks a citation refers to?*

Read `start_block_index` and `end_block_index` on the citation. Citations of search results have the type `search_result_location`, and those two integers mark a range within the cited result's `content` array. The start is the 0-based position of the first cited block, and the end is exclusive.

The `cited_text` field holds exactly the text of the blocks in that range, concatenated. It equals `content[start_block_index:end_block_index]` joined together. You can display `cited_text` as it is, or use the two indices to highlight the matching blocks in your own copy of the document.